Prosper Global, a global humanitarian organization, reported that Claude compressed a market dataset analysis for its Sudan research from about a week into a day and a half. Nayid Orozco said the analysis would otherwise have taken a very different and less rigorous form, if it was possible at all. The processing script that came out of the work went into production, allowing repeated analysis of market disruption and shifts.